A freelance translator passes the last quiz of a course on Claude Academy, then visits Your learning and sees no badge. She starts wondering whether she must take all the quizzes again.

She doesn't. Normally, Claude Academy issues a completion badge, its record of a finished course, automatically when the final required quiz is passed, and prints the name from the learner's Claude account on it. Sometimes Academy can't pre-fill that name, and in that case the badge may be missing from Your learning until it is claimed.

The fix is short: she opens the course, claims the badge, and types her name when asked. Claude Academy has stored her quiz passes, so none of her work is lost while the badge waits.